**Q: An older internal guide tells me to kick off work by defining an outcome. Does that still apply to self-hosted Claude Managed Agents 0.20.0?**

That guide is out of date. Outcomes became unavailable in releases after 0.16.0, and sending a `user.define_outcome` event returns a `400` error. Put the task in a `user.message` event instead, and update any client that still sends the old event type.

Timing matters if another of your deployments still runs 0.16.0 or earlier. An outcome that is open at the moment of the upgrade never gets a verdict. Let the open ones finish before you switch releases.